# Compatibility memo: can our project mount files in Claude Managed Agents?

Mounting means making an uploaded file available in the sandbox of a Managed Agents session, where the agent can read and process it. Four questions settle whether a project can use it.

**Is our platform covered?** The feature is in beta, under the header `managed-agents-2026-04-01`, on the Claude API, Amazon Bedrock, Claude Platform on AWS, and Claude Models on Google Cloud (Anthropic managed). The standard route is an upload through the Files API followed by a session resource of type `file`. Amazon Bedrock is the exception, since its sessions obtain files without the Files API.

**Is our model covered?** These model IDs are supported:

- Fable: `claude-fable-5-2`, `claude-fable-5-1`, `claude-fable-5`
- Mythos: `claude-mythos-5-2`, `claude-mythos-5-1`, `claude-mythos-5`, `claude-mythos-preview`
- Opus: `claude-opus-5-6`, `claude-opus-5-5`, `claude-opus-5`, `claude-opus-4-8`, `claude-opus-4-7`, `claude-opus-4-6`, `claude-opus-4-5-20251101`
- Sonnet: `claude-sonnet-5-6`, `claude-sonnet-5-5`, `claude-sonnet-5`, `claude-sonnet-4-6`
- Haiku: `claude-haiku-5-5`, `claude-haiku-4-5-20251001`

**What does mounting do to our storage quota?** Each mounted file receives a new `file_id` that refers to its instance inside the session. Those copies are excluded from Files API storage limits.

**How is data retained?** The feature is not eligible for zero data retention (ZDR). The one exception is self-hosted Managed Agents under Legacy ZDR. Sessions are stateful resources, and a session's transcript stays until you delete it.